Keeping the clause table and redlined draft beside the counterparty's original file starts with placing the MSA and the playbook in the same local folder, for example `Contracts / Acme-MSA` holding `Acme-MSA-v3-counterparty.docx` and `contract-playbook-2026.pdf`. In the Claude desktop app, clicking **+ Add folder** and choosing it makes it the working folder for Claude Cowork, the place where Claude finds its inputs and saves the review results.